**Q: I think of a federation rule as a filter on incoming JWTs. Is that all it does?**

Filtering is one third of it. In Workload Identity Federation for the Claude API, a federation rule (`fdrl_...`) binds an issuer to a service account and has three parts:

1. **Match** holds the conditions that an incoming JWT must satisfy, built from `subject_prefix`, `audience`, `claims`, and `condition`.
2. **Target** names the service account that a matched JWT maps to.
3. **Authorization** sets the OAuth `scope` granted on the minted token and its `token_lifetime_seconds`.

So besides deciding whether a JWT is accepted, the rule determines which identity the Anthropic access token acts as, what that token may do, and how long it lasts.